Keeping Claude Code aligned with a team's evolving practices is the job Anthropic gives to living documentation in its guide to scaling agentic coding across an engineering organization. That documentation takes the form of a project-level CLAUDE.md file. According to the guide, such a file might describe what the development environment requires, the standards for testing and code, the key architectural patterns, and the areas the team is currently focused on.